A workflow's text is available from the agent that wrote it in Claude Managed Agents (beta). The workflow is the program that the agent writes to run many agents for your request, and a workflow run is its execution. Wait until the run has ended and the session is `idle`. Then send a `user.message` that asks for the workflow word for word and tells the agent not to start another run:

```text
Print the workflow that you started the run with, word for word, in one code block. Do not start another run.
```